# Decision Guide: Choosing a Chat Privilege in the Zoom Video SDK for Web

A chat privilege is the setting that decides what kinds of messages participants may send. The chat guide in the partner-built Zoom plugin for Claude shows three values of `ChatPrivilege`, which is imported from `@zoom/videosdk`. Below, `client` is the main SDK client and `chatClient` is the result of `client.getChatClient()`.

**Should participants chat both publicly and privately?** Choose `ChatPrivilege.All`. It allows messages to everyone, which `chatClient.sendToAll(text)` sends, and private ones, which `chatClient.send(text, userId)` sends to a single user. The `userId` and `displayName` of each user who can be messaged come from `chatClient.getReceivers()`.

**Should all conversation stay public?** Choose `ChatPrivilege.EveryonePublicly`. Participants can send only to everyone, and private messages are not allowed.

**Should chat be off?** Choose `ChatPrivilege.NoOne`, under which chat cannot be sent.

Only the host can apply the choice, by calling `setPrivilege`. The value in force is read with `getPrivilege`.

```javascript
import { ChatPrivilege } from '@zoom/videosdk';

// Host only
await chatClient.setPrivilege(ChatPrivilege.EveryonePublicly);

const privilege = chatClient.getPrivilege();
```

The interface can follow the host's decision by listening for `chat-privilege-change`, whose payload contains `chatPrivilege`. The plugin's example disables the chat input and shows a notification when the new value is `NoOne`, and enables the input for any other value:

```javascript
client.on('chat-privilege-change', (payload) => {
  const { chatPrivilege } = payload;

  if (chatPrivilege === ChatPrivilege.NoOne) {
    disableChatInput();
    showNotification('Chat has been disabled by host');
  } else {
    enableChatInput();
  }
});
```